Moving Zoom meeting reports into a business intelligence (BI) tool can mean producing a file, loading a warehouse, or repeating that load on a schedule. A CSV export handles the file, a JSON export handles the data warehouse, and a scheduled daily job handles the repetition. All three appear as Node.js examples under "Exporting Data for BI Tools" in `usage-reporting-analytics.md`, a use-case guide that ships with the Zoom plugin for Claude. That plugin lives at `partner-built/zoom-plugin` in the GitHub repository `anthropics/knowledge-work-plugins`.